A token is a chunk of text together with its numerical ID. When text is sent to a language model such as Claude, it arrives as a list of these IDs, with one number per chunk, drawn from a vocabulary that the model learned. The model does not receive the raw string as the user typed it, and it does not receive one number per character from a fixed table.